Suppose an agent in a Claude Managed Agents session proposes a tool call against the wrong file, and you want to refuse it and say what was wrong. At the **Allow tool call?** prompt shown by `ant beta:sessions connect` (version 1.32.0 or later of the `ant` CLI), skip **Yes** and **No** and pick **No, and tell the agent why**. Your typed reason becomes the `deny_message` of the `user.tool_confirmation` event, which is the event the CLI sends for whichever option is selected.